**Q: My SSH login needs an approval on my phone, and Claude Desktop keeps giving up before I finish. Can I make it wait longer?**

Set `ConnectTimeout` in the host's entry in `~/.ssh/config` to a value that gives you enough time. By default, Claude Desktop times out the connection for an SSH remote session after 30 seconds. When the device's OpenSSH client makes the connection, a route that passes through a jump host or a `ProxyCommand` can be given more time than that. `ConnectTimeout` is the fix for two situations: a route that is always slow, and a connection that expires while you are typing or approving a sign-in, which is what you're seeing.